The Inspector V2 Working Group is a Working Group of the Model Context Protocol (MCP) community. Its job is to build Inspector V2, a new web-based MCP inspector. The group describes the tool as redesigned from the ground up, and it names two goals for that redesign: maintainability and reliability. Its work takes place in the `modelcontextprotocol/inspector` repository.